A database administrator is told that one of the plant's systems has no ready-made link from its maker. He needs to know what he would have to supply for a connection to be built some other way.

When no MCP server exists for a system, the connector options step of the `onboarding` skill in Claude for Manufacturing moves to its third rung. It gives the access tier that the plugin's registry lists for that kind of system: REST API, OData, SQL or export. It also states what the `custom-connector` skill would need from the plant to build on that tier, such as an API user, a read-only database view or an export path. The step's sample output lists Epicor Kinetic as "REST API (registry, tier 3)", needing an Epicor API user with read access to jobs and parts.